When a TypeScript browser agent needs a different set of operations than the defaults, the change happens as the driver is constructed. With the beta browser toolset in the Anthropic TypeScript SDK, you write `{ enabled: true }` or `{ enabled: false }` for each member you want changed and place those entries in the options object under `configs`. The class below, `MyBrowser`, has to implement `read_console` for this to be valid:

```typescript
const configs = { navigate: { enabled: false }, read_console: { enabled: true } };
const browser = new MyBrowser(backend, { configs });
```